**Listing telemetry destinations and removing one**

Removing a telemetry destination from an organization requires only its `destination_id`: the request is DELETE /v1/organizations/telemetry_destinations/{destination_id}, and the result has the type `BetaDeletedTelemetryDestination`. Viewing the destinations is a GET to /v1/organizations/telemetry_destinations, which yields `BetaTelemetryDestination` items in a `SyncPageCursor`. Anthropic's Python SDK names these beta calls `delete(destination_id)` and `list(**params)`, and places them on `client.beta.organization.telemetry_destinations` of the SDK client `client`.

```python
destinations = client.beta.organization.telemetry_destinations
destinations.list()                  # SyncPageCursor[BetaTelemetryDestination]
destinations.delete(destination_id)  # BetaDeletedTelemetryDestination
```